No training on the organization's data, the shortest possible retention window for inputs, and real certifications instead of promises: these were the requirements for a model that would triage community feedback possibly touching safeguarding. Speed was not the first concern; "data, responsibility and control" were. Anthropic's commercial terms plus its ISO 27001, ISO 42001, and SOC 2 certifications were, in Nayid Orozco's words, "what let us even start the conversation." Orozco is AI Solutions and Delivery Manager at Prosper Global, which set these criteria for its CARM feedback mechanism.